`chat_message:read:admin`, a Zoom classic OAuth scope (an app permission with associated APIs), is described as "View all users' team chat messages". Five APIs are associated with it: Get a message, Get a forwarded message, Retrieve a thread, List user's chat messages and List a user's chat sessions. It is narrower in APIs than the current-user scope `chat_message:read`, since List reminders, List bookmarks and List scheduled messages are not listed for it. The Zoom plugin in anthropics/knowledge-work-plugins documents this in `classic-scopes.md`.